Model IDs for models earlier than Claude 4.6 need an edit when you migrate from Claude Models on Google Cloud (Google managed) to Claude Models on Google Cloud (Anthropic managed). Replace the `@` that precedes the snapshot date, the date at the end of the ID, with a hyphen. For example, `claude-haiku-4-5@20251001` becomes `claude-haiku-4-5-20251001`.